Only a schema and a returned result reach Claude from a tool that a developer has written; the implementation stays with the application. When Claude wants, say, a shipping quote, it cannot invoke the function directly. The Claude API response instead names the tool and supplies its arguments as a JSON object. The application computes the quote and delivers it on the following request in a `tool_result` block. The block that carried the name and arguments is `tool_use`.